**One browser action failed mid-turn. Run the rest?**

*Claude sent three browser actions in one response and the second one errored. My instinct is to run the third anyway and let Claude sort it out. Fine?*

No. The browser use tool requires you to stop at the first failed call in a turn. If you drive the beta browser toolset from the Anthropic Python or TypeScript SDK with your own loop instead of the tool runner, the third action must not execute.

Skipping it does not mean dropping it, though. Each later call in that turn still gets a `tool_result`, which you build yourself: it carries the text "Not executed: an earlier action in this turn failed.", `is_error` set to true, and the call's `toolset_name`. In your case, the first two results come from `tool_result` (TypeScript: `toolResult`) and the third is that skip answer.